**What happens when a connector's access token expires**

After a user signs in to a Model Context Protocol (MCP) server through OAuth, Claude holds an access token that can expire. Claude responds to expiry by refreshing the token, and the developer's token endpoint has to satisfy the requirements Claude sets for that step. This part of the OAuth setup for a Claude connector is called token refresh.